The backlog for a campsite-availability chatbot on Azure includes a ticket titled "build token swap and renewal timer". The ticket can be closed unbuilt. Under Workload Identity Federation, the Anthropic SDK exchanges the Microsoft Entra token at `POST /v1/oauth/token` and refreshes the resulting Claude API access token itself, once the app supplies the identity token option:

| SDK | Option |
| --- | --- |
| C# | `IdentityTokenProvider` |
| Go | `option.WithFederationTokenProvider()` |
| Java | `IdentityTokenConfig` |
| PHP | `identityProvider` |
| Python | `identity_token_provider` |
| Rust | `.identity_token()` |
| TypeScript | `identityTokenProvider` |

What remains for the team is obtaining the Entra token for the chatbot's managed identity, either from the platform's token endpoint or from the Azure Identity library. Where the option takes a token provider, the SDK invokes that provider again at every refresh.